**`claude-haiku-5-5` in the Claude Cookbook web page summarizer**

`claude-haiku-5-5` is the model ID with which the Claude Cookbook recipe "Summarizing web page content with Claude Haiku" calls Claude Haiku. A model ID is the string that tells the Claude API which model should answer a request. The recipe's Python code stores the ID in a constant during setup, directly after creating the client with the Anthropic Python library:

```python
from anthropic import Anthropic

client = Anthropic()
MODEL_NAME = "claude-haiku-5-5"
```

That constant is later passed as `model=MODEL_NAME` when the recipe requests the summary.